Moving files between Claude Desktop and an organization's managed MCP servers is controlled by one boolean key for each direction. Claude Desktop v19.28495.1, released 2026-12-15 and also covering 19.28495.0, introduced the pair. In non-MDM or Bootstrap JSON they appear in the `mcp` object, and this example allows downloads but not uploads:

```json
{"mcp": {"fileUploadsEnabled": false, "fileDownloadsEnabled": true}}
```

In an MDM deployment, uploads are governed by `mcpFileUploadsEnabled` and downloads by `mcpFileDownloadsEnabled`.